A Lead Maintainer of the Model Context Protocol (MCP) project who is leaving may not always be able to say so in writing. In the ordinary case, written notice from the departing person triggers succession, whatever the reason for leaving. In the case where notice cannot be given, the remaining Lead Maintainer(s) or the Core Maintainers determine that the person cannot continue to serve, and succession begins at that point. These two triggers come from the Succession procedure of SEP-2085, a Final proposal dated 2025-12-05 that records the design as accepted.